The `customer-inquiry-intake` skill in the Claude for Manufacturing plugin produces a bid/no-bid recommendation that the estimator confirms, and that confirmation is Chain 1's second gate. It is placed after the questions to the customer rather than at the very front, because a sound call often needs those questions already in flight. It still comes ahead of every costing step. The `quote-build` skill proceeds on a `no_bid` if the estimator says to, since the result is "a recommendation and not a verdict".